Several common jobs in X Ads (Twitter Ads) work each have a named skill for Claude. Attribution is handled by `x-ads-attribution`, targeting review by `x-ads-audience-review`, spend projection by `x-ads-budget-pacing`, planning by `x-ads-campaign-plan`, conversion checks by `x-ads-conversion-qa` and ad briefs by `x-ads-creative-brief`. These six are among the 12 read-only skills in the Claude marketplace plugin X Ads - Automations.app.